**Uneven reasoning across the requests of a Claude agent turn**

Expect the bulk of Claude's reasoning in the request that directly follows the user's input; that is the typical distribution in a Claude API tool loop on a supported model like Claude Sonnet 5.6. Later requests that do nothing but handle tool results may contain no thinking at all. A developer might assume a higher effort setting rules this out, but skipping is possible at every effort level, and that includes `xhigh` and `max`.